**I keep re-explaining my project to Claude every time I open a new session. Someone mentioned Perseus Vault. What is it?**

Perseus Vault is a plugin listed on the Claude marketplace at claude.com under the full name "Perseus Vault — Persistent Memory for Claude." Its purpose is to give Claude durable memory across sessions, so that information stored in one conversation can be available in a later one. The listing describes it more broadly as persistent, deterministic memory for AI agents and sums up that pitch with the tagline "They guess, we remember." Those descriptions are the listing's own characterization of the product.